**Why code migrations stalled at Money Forward**

Code migration was the task that exposed the limits of the AI coding tools Money Forward's engineers had been using. Anthropic's case study says the challenge went deeper than compatibility with integrated development environments (IDEs): the existing tools could comprehend only a single project inside one IDE, so migration work hit a wall. The tool that the case study contrasts with them, for grasping and moving through context that spans languages and repositories, is Claude Code.